**The Authorization server field**

**Authorization server** names the OAuth issuer for a Claude Desktop managed MCP server, as a JSON array such as `["https://api.box.com"]`. It is required whenever **Client secret** or **Client secret helper script** is set. Claude Desktop sends the secret only to the token endpoint of the issuer named in this field. As a result, a misconfigured or compromised MCP server can't redirect the token exchange, and the secret with it, to another server.